For audio in Docker or on a headless machine, the Zoom plugin for Claude (anthropics/knowledge-work-plugins repository) shows two options for the Zoom Video SDK for Linux and prefers one of them. PulseAudio virtual devices are the first option, but the plugin's guide favors the virtual speaker and mic inside the SDK itself. In C++:

```cpp
session_context.virtualAudioSpeaker = new VirtualSpeaker();
session_context.virtualAudioMic = new VirtualMic();
```

The preferred route therefore goes through `session_context.virtualAudioSpeaker` and `session_context.virtualAudioMic`.